# Questions about `agent.tool_execution` parents and slide workers

The answers cover traces that the Claude for M365 add-in (Excel, PowerPoint, Word, Outlook) sends to a custom OpenTelemetry collector, in Claude Enterprise organizations and in direct-provider deployments on Amazon Bedrock, Google Cloud Vertex AI, Microsoft Foundry, or an LLM gateway.

*Which span shows what Claude did to the document?*
`agent.tool_execution` is the primary record. It has SpanKind `INTERNAL`, and a tool call has one such span at most.

*Why do these spans have different parents?*
Three parents are possible. The usual one is the `agent.stream` span of the model call that asked for the tool. A tool that starts after that call has ended attaches to the turn's root, `agent.query`. The third belongs to Claude for PowerPoint with a Claude account sign-in, where `delegate_slides` builds several slides at once: each call that the add-in runs or refuses for a slide worker attaches to the `delegate_slides` span.

*Why does a worker's span have no `tool.accept_decision`?*
That attribute (`manual`, `auto_accept` or `deferred`) records whether the user's approval was required as the tool started, without recording any approval card or answer. Workers' calls never ask, so one decision on the `delegate_slides` span covers their edits. The attribute is also unset for tools that the model provider runs, where `tool.caller` is `server_tool`.

*Can a worker span's duration be read as run time?*
It cannot, because it includes any wait behind the same worker's earlier edits and checks of that slide. The span also has no `tool_run` event.

*What do a worker's results look like?*
On success, `tool.output` contains the text that the worker received, with pictures left out. A refused call carries `tool.error_type` `blocked` if it named another slide, or `unknown_tool` if it named a tool outside the worker's set.